**Why a Cowork debrief brief contains no verdict**

Hiring decisions are made by the interview panel and not by Claude, so a debrief brief written in Claude Cowork only arranges the evidence. It covers five things: the panel's points of convergence, its splits, strong signals as opposed to anecdotal ones, competencies left uncovered, and three questions for the meeting to resolve. Stating what not to do keeps the boundary explicit, which is why the suggested interview debrief prompt finishes with this line:

```
Do not recommend hire or no-hire; that decision belongs to the panel.
```